**Text properties and `fontFamily`**

The text properties of a Claude Code mod's message `style` are `color`, `fontFamily`, `fontSize`, `fontWeight`, `italic`, `letterSpacing`, and `lineHeight`. They affect messages in the Desktop app's Code tab on Claude Code v2.1.329 or later. `fontFamily` is a list with one item, and that item must be `sans`, `serif`, `mono`, `cursive`, or `code`, where `code` is the app's code font. `$.theme.set` rejects any other value. In JavaScript:

```javascript
const style = { Text: { fontFamily: ['serif'], fontSize: 15 } }
```